**Q: My Managed Agents session goes idle, and I'd like my TypeScript code to tell whether a refusal caused it. Does the SDK expose that?**

Yes. Version 0.130.0 (2026-09-30) of the Anthropic TypeScript SDK added a refusal stop reason and `stop_details` to Managed Agents session idle events, so the idle event is where to look. The same release added repository error types to Managed Agents session errors.

If you filter when you list events, the previous release matters as well: version 0.129.0 (2026-09-28) added typed event type values to the Managed Agents events list filter. Version 0.130.0 is the first release that includes all three additions.